X, LinkedIn, Reddit, YouTube, TikTok, Instagram and Facebook can all be reached from within Claude Code through a single social media automation plugin. Those seven services are only part of its range, since the total stands at 28+ platforms. The plugin is called Postiz, and it is the claude.com marketplace entry by Nevo David for scheduling posts, uploading media and tracking analytics on these services.